**What state a Rust MCP chatbot client keeps**

Four things persist while the Rust tutorial client for the Model Context Protocol (MCP) runs. It needs an HTTP client (`reqwest::Client`), an `rmcp` session that may not exist yet, the tools converted for the Messages API (`Vec<ToolDefinition>`), and a compiled `jsonschema` validator for every tool that declares an `outputSchema`, looked up by tool name. The session and the validators are typed like this:

```rust
session: Option<RunningService<RoleClient, ClientConfig>>,
output_schemas: HashMap<String, Validator>,
```

Together with the `http` and `tools` fields, they make up the struct called `MCPClient`.